Epoch-microsecond strings such as `"1759178010641129"` are how the `skills-2025-10-02` beta of the Claude Skills API names an Agent Skill version in a URL. After removing that header, put the version's ID in the URL instead, in the form `skver_...`. Beta-era IDs beginning with `skill_version_` remain valid input. When you want whichever version is most recent and would rather not look up its ID first, a single request does it: `GET /v1/skills/{skill_id}/versions/latest`.